A token from Resumable Messages (beta, Claude Platform) accompanies many stops but not all of them. The resumption token is what a later request sends to continue a stopped turn. For a compaction request the answer is fixed: it never gets one. For a short response the outcome is uncertain, since it might get none. Further conditions beyond these two can also keep a token from being issued.